# Code review: a `fallbacks` entry for the beta Claude Messages API

The pull request adds `fallbacks`, the server-side retry on a substitute model after a policy decline, and sends the header `anthropic-beta: server-side-fallback-2026-07-01`. The `output_config` and `speed` rules cited below apply with that header.

```json
{
  "model": "<primary-model>",
  "max_tokens": 8192,
  "speed": "fast",
  "output_config": {
    "effort": "xhigh",
    "format": {"type": "json_schema", "schema": {"type": "object"}}
  },
  "messages": [{"role": "user", "content": "Classify this ticket."}],
  "fallbacks": [
    {"model": "<fallback-model>", "max_tokens": null, "output_config": null, "speed": null}
  ]
}
```

**`"max_tokens": null` is harmless.** An entry's `max_tokens` stands in for the request's on that attempt, but `null` and omission both fall back to the request's 8192.

**`"output_config": null` breaks our parser.** A null `output_config` runs the attempt with no format and no task budget, at the fallback model's default effort. Please remove it. The entry's `output_config` is otherwise combined with the request's one field at a time, so an omitted `format` inherits our schema. Only set `format` to `null` when you want an unformatted attempt.

**Don't assume `xhigh` carries over.** An omitted `effort` uses the request's level only when the fallback model supports that level with the attempt's `thinking`. If the model doesn't support it, the request sets none, or the entry says `null`, the model's default effort applies. Valid levels are `low`, `medium`, `high`, `xhigh` and `max`.

**`"speed": null` forces `standard`.** The field accepts `"standard"` or `"fast"`. Left out, the attempt runs `fast` only when the request sets `speed` to `fast` and our organization can use fast mode on the fallback model; otherwise it runs `standard`.

Suggested entry: `{"model": "<fallback-model>"}`.